**What the evaluating model has to send back**

When a model evaluates a Claude Code prompt hook (`type: "prompt"`), free-form text is not the expected answer; it must respond in JSON. The verdict, true or false, goes in `ok`. A negative verdict cannot stand alone, since an explanation in `reason` becomes mandatory once `ok` is `false`. The model may also add a true-or-false `impossible` field, but it can leave that one out. Together these fields make up the prompt hook response schema.

```json
{"ok": false, "reason": "Explanation for the decision"}
```